Access to self-hosted Claude Managed Agents, the form of Managed Agents that runs on your own server, is available by request. The request goes to your Anthropic account team. Your Claude Console organization might have access already. Members of such an organization sign in to the Claude Console at https://platform.claude.com and then switch to the organization that holds the access.